A subtitle-localization studio mixes several Claude models in its bulk jobs and needs very long responses for full seasons of television. Before rewriting the pipeline, its developer wants to know which models can go past their usual output ceiling.

The answer is tied to the Message Batches API and a beta header, `output-300k-2026-03-24`. With that header, batch output can reach 300k tokens on these models:

- Opus: Claude Opus 5.5, Claude Opus 5, Claude Opus 4.8, Claude Opus 4.7, Claude Opus 4.6
- Sonnet: Claude Sonnet 5.5, Claude Sonnet 5, Claude Sonnet 4.6
- Haiku: Claude Haiku 5.5

The studio should route its longest season files to one of those nine models, submit them as batches, and include the header. The increase is in beta and does not change the synchronous Messages API limit, which is 128K tokens for Claude Sonnet 4.6 and Claude Haiku 5.5.